**`allowedMcpServers`, `deniedMcpServers` and related MCP controls in Claude Code**

`allowedMcpServers`, `allowManagedMcpServersOnly` and `deniedMcpServers` are managed settings keys, and `managed-mcp.json` is a file. Together they are the four managed controls that restrict MCP servers in Claude Code. MCP servers are an egress path, which means they can carry session content off a machine. Claude Code records MCP activity in three OpenTelemetry events: `mcp_server_connection` for connects, disconnects and connection failures, `tool_decision` for whether a call was allowed or denied, and `tool_result` for calls that ran without being interrupted.